Priya is letting a chat client control her team's agents, and two things bother her. A session emits a running stream of events when she wants one call that returns an answer. And whoever holds the access token should not be able to reach every agent.

The Managed Agents: MCP Server (TypeScript) quickstart, in Anthropic's claude-quickstarts repository, handles both. The server exposes the Claude Managed Agents Sessions API as nine tools. One of them, `wait_for_idle`, turns the session's event stream into a single request/response call, which gives Priya the ask-and-wait shape she was after.

Her second worry is met by an agent allowlist, a list of permitted agents. It limits what a bearer-token holder can reach.